**Getting a grant report out as a file**

A funder's submission portal accepts only uploaded files, and Elena, who writes grants for a community garden, has her finished report open in a panel beside her Claude conversation. She has started copying it paragraph by paragraph into a word processor.

Export makes that copying unnecessary. Her report is a Claude artifact, meaning work that Claude builds beside a chat and hosts on its own page. When such work has to leave Claude, it can be exported as a file in the format the destination needs.

Two places lead to the command. Elena can open Share and choose Export, or she can open the artifact's title menu and choose Export there. Because her report is a doc, her format choices include Word and Google Docs, and she picks Word for the portal.